A freelance developer, Priya, is building live captions for a client's Zoom webinars-style team calls. She has an account with a speech-to-text provider and a key, and needs to know which address to stream to and where the key goes.

Step 6 of the Linux transcription bot guide in the Zoom plugin (partner-built/zoom-plugin in anthropics/knowledge-work-plugins) shows an example class, `AssemblyAIClient`, that talks to the AssemblyAI transcription service. Its `connect()` method opens a WebSocket to `wss://api.assemblyai.com/v2/realtime/ws?sample_rate=32000` and passes the API key in the `Authorization` header.

```cpp
class AssemblyAIClient {
private:
    WebSocketClient ws;
    std::string api_key;

public:
    void connect() {
        ws.connect("wss://api.assemblyai.com/v2/realtime/ws?sample_rate=32000", {
            {"Authorization": api_key}
        });
    }
};
```

The `sample_rate=32000` in the address matches the 32000 Hz that the guide gives as the typical sample rate of Zoom's raw audio. The header value in the example is the key itself.